A medical writer preparing a drug trial protocol has written that dosing stops when a participant becomes pregnant, and a reviewer asks what happens to that participant afterward. The clinical-trial-protocol skill in Anthropic's anthropics/life-sciences repository covers this in its Step 4 subskill, `04-protocol-operations.md`, which tells Claude how to write Section 8.3.9 (Reporting of Pregnancy).

Under that guidance, each reported pregnancy is followed through delivery until its outcome is known. The possible outcomes named are live birth, miscarriage, elective termination, ectopic pregnancy and stillbirth. An outcome report then records the pregnancy outcome, complications, and birth defects if there are any. One item carries a condition: information on the infant's health at birth is obtained only if the participant consents.